**Which errors should my handler expect from the Update User call, and where in the response is the code?**

The Claude API's beta Update User endpoint, `POST /v1/organizations/users/{user_id}`, lists one error code of its own: `sandbox_egress_restricted`, which comes with HTTP status 403. You read that code from the response body, where it is the value of `error.details.error_code`. A handler can therefore check that field when a role update comes back with a 403. Don't treat it as the only failure possible, though: like any method of the Claude API, Update User can also return the API's general HTTP errors.